A retailer on AWS uses a merchandising assistant from a vendor built on Claude Platform and is creating its own encryption key for the vendor to register. Its engineer follows Anthropic's AWS KMS key guide and starts to scope the key to particular workspaces.

For a customer of an Enterprise Frontier Safeguards (EFS) platform, that guide changes in two ways. The key is not limited to specific workspaces. In the key policy, the `StringEquals` block is replaced with one that names the vendor's organization UUID and the customer's user profile ID:

```json
"StringEquals": {
  "kms:EncryptionContext:anthropic:org_uuid": ["<ORGANIZATION_UUID>"],
  "kms:EncryptionContext:anthropic:user_profile_id": ["<USER_PROFILE_ID>"]
}
```

The vendor fills in both values in the instructions it sends; together they tie the key to the retailer's account with the vendor. When the key exists, the retailer sends its ARN back to the vendor.